**Reading a 403 when adding a service account to a workspace**

If a request to `POST /v1/organizations/service_accounts/{service_account_id}/workspaces` comes back with status 403, look at `error.details.error_code` in the response body. Apart from the general HTTP errors shared by all methods, the specific code listed for this endpoint is `sandbox_egress_restricted`, which is paired with 403. The endpoint is the Claude API's beta Add Workspace To Service Account method.